**How to start a tools-only MCP server in Ruby over stdio**

These steps assume a file named `weather.rb` that already defines two Model Context Protocol (MCP) tool classes with the MCP Ruby SDK, `GetAlerts` and `GetForecast`, as in the Ruby weather server tutorial.

**1. Create the server.** Call `MCP::Server.new` and give it four things: a name, a version, the tool classes and the capabilities.

```ruby
server = MCP::Server.new(
  name: "weather",
  version: "1.0.0",
  tools: [GetAlerts, GetForecast],
  capabilities: { tools: {} }
)
```

**2. Keep the capabilities accurate.** The `capabilities` argument is how clients learn what the server offers. Since the weather server has tools and nothing else, it passes `{ tools: {} }`. Leave the argument out and the gem advertises prompts, resources and logging along with tools.

**3. Attach the transport.** For stdio (standard input and output), wrap the server in the stdio transport class and open it:

```ruby
transport = MCP::Server::Transports::StdioTransport.new(server)
transport.open
```

**4. Run the file.** From the project directory, start the server with:

```bash
bundle exec ruby weather.rb
```

The process now listens for messages from MCP hosts. A host is the application that connects to the server, and the tutorial uses Claude for Desktop in that role, although servers can connect to any client. The command in this step is also the one that Claude for Desktop is later configured to run when it launches the weather server.